**Q: My first call to the Claude for Government Analytics API gave me a single lump total. I was hoping for something like daily numbers per model. What did I miss?**

Two parameters that split the rows. `time_bucket_width` splits them in time: `1d` for UTC days, `1h` for hours. Without it, a row covers the whole range. `group_by[]` splits them by any of `actor` (the member), `product`, and `model`. Without it, a row is a total.

For daily rows per model on the beta API's `/usage` or `/cost` path, use a query like this:

```text
starting_at=2026-10-31T00:00:00Z&ending_at=2026-11-07T00:00:00Z&time_bucket_width=1d&group_by[]=model
```

Note that `ending_at` is required whenever you send `time_bucket_width`. To split by more than one field, repeat `group_by[]`, as in `group_by[]=actor&group_by[]=product`.